An amateur football league's scheduling bot hangs now and then. In one turn, its Claude agent asks to check pitch availability and then to publish a fixture change, which the secretary must approve. The developer handles the approval first and blocks everything until the server acknowledges it. The acknowledgement doesn't come.

He is right to wait before publishing. In Claude Managed Agents, a client that real users depend on runs an approved custom tool (a function that the application executes) only once the server echoes its `allow` on the stream. The catch is that this echo can wait for the turn's earlier calls. Blocking on it while the availability check is unanswered can leave each side waiting for the other.

The fix is to send the `user.tool_confirmation`, keep answering earlier calls with their `user.custom_tool_result` events without waiting, and publish the fixture when the echo arrives.